HLE and an internal physics set were the two other benchmarks on which Anthropic tested time signals for Claude agents, meaning a statement that time matters plus the elapsed time on every request. Savings were much smaller than on DRACO, where a single Claude Opus 5.5 agent at `medium` effort took 47% less time. The typical HLE task took 14% less time. The typical physics task took 7% less, and the physics score dropped 3.0 points. Setting effort to `low` saved more time and money than the time signals and gave up more score.